The `/semester-handoff` skill in Anthropic's legal-clinic plugin, Claude for Law School Clinics, describes itself as "the mirror of /ramp." The two skills deal with opposite ends of student turnover. `/ramp` onboards the new cohort of students, while `/semester-handoff` offboards the departing cohort by producing handoff memos that capture what the next student needs to know about every active case.